`MessageCreateParams`, from the package `com.anthropic.models.messages`, holds a Messages API request in the Anthropic Java SDK (`com.anthropic:anthropic-java:3.27.0` on Maven Central). Its `builder()` sets the model, the token limit and a user message, and `build()` finishes the object. A client from `AnthropicOkHttpClient.fromEnv()` accepts it through `client.messages().create(...)`, and `message.content()` returns the reply from Claude Opus 5.6.

```java
import com.anthropic.client.okhttp.AnthropicOkHttpClient;
import com.anthropic.models.messages.MessageCreateParams;
import com.anthropic.models.messages.Model;

static void main() {
    var client = AnthropicOkHttpClient.fromEnv();
    var message = client.messages().create(MessageCreateParams.builder()
        .model(Model.CLAUDE_OPUS_5_6)
        .maxTokens(1024)
        .addUserMessage("Hello, Claude")
        .build());
    IO.println(message.content());
}
```